**Gaps in the sequence of thinking blocks**

Dropping the oldest `thinking` blocks from a Claude API replay leaves an unbroken run, and so does dropping the newest. Removing one in between, or changing the order, does not, even with everything else in the prefix untouched. When a strip is forced, make it deterministic and record it so that later requests repeat it exactly. A gap or reorder fails the preserved thinking chain check as `predecessor_missing` or `predecessor_reordered`, with the header `kind=predecessor_missing; pattern=not_applicable`.